**Q: I'm setting up evals for my Claude Code plugin and will have a lot of cases. Where do they go, and can I sort them into folders?**

The whole suite for `claude plugin eval` lives under the plugin's eval directory, which is `evals/` unless you configured a different one. Each case gets its own directory, and a directory counts as a case when it holds a `prompt.md` or a `case.yaml`. To group cases, nest them under a directory that isn't a case itself:

```text
evals/
└── formatting/          # group: no prompt.md or case.yaml
    └── short-input/     # case
        ├── prompt.md
        └── graders/
            └── has-title.md
```

Every case also needs at least one grader to load.